Sending a late tool result on Amazon Bedrock (bedrock-runtime) requires InvokeModel outside AWS GovCloud; a Converse integration can't do it. The model must also be one of 13. Those are Claude Haiku 5.5; Claude Sonnet 5, 5.5 and 5.6; Claude Opus 4.8, 5, 5.5 and 5.6; Claude Mythos 5.1 and 5.2; and Claude Fable 5, 5.1 and 5.2. With those conditions met, an application can first answer a slow call with `status: "running"`, which is how async tools on the Messages API work.